Reviewing a colleague's cluster setup, Ravi notices that the API runs with full privileges and that any pod can talk to it. He wants to tighten both.

The example Kubernetes Operations skill from plugin-dev's advanced plugin example (enterprise-devops sample, anthropics/claude-plugins-official) advises running as a non-root user, using a read-only root filesystem and dropping unnecessary capabilities. A security context sets these:

```yaml
securityContext:
  runAsNonRoot: true
  runAsUser: 1000
  readOnlyRootFilesystem: true
  capabilities:
    drop:
      - ALL
```

To restrict pod communication, the skill uses a NetworkPolicy. Its sample allows ingress to pods labeled `app: api` from pods labeled `app: frontend`:

```yaml
apiVersion: networking.k8s.io/v1
kind: NetworkPolicy
metadata:
  name: api-allow
spec:
  podSelector:
    matchLabels:
      app: api
  ingress:
    - from:
      - podSelector:
          matchLabels:
            app: frontend
```